**Q: I assumed Cresta's advice for customer experience agents is to lock everything down with fixed rules. Isn't that the safe route?**

A: Cresta's Renjie Li, Engineering Lead for the Conductor agent builder, argues against that. "You don't want to go too deterministic, otherwise you create a giant decision tree trying to map out every possible branch," he said. Li also named the other side: "there are enterprise-critical workflows that you need to make sure work all the time, especially for highly regulated industries with low risk tolerance." His position is to harden those workflows while keeping flexibility elsewhere. According to Li, Conductor helps discover and harden the deterministic requirements.